**Requests that lead to competitive-analysis**

A user who types "build a market map", "benchmark X against peers" or "who are the competitors to X" is using wording that Anthropic lists as a trigger for one particular skill. Six broader request types lead to the same place: an investment memo deck, a strategic review, a market positioning assessment, a peer comparison, a competitor analysis or a competitive landscape. The skill written for all of these is `competitive-analysis`, part of the Market Researcher plugin in the GitHub repository anthropics/financial-services.